At an insurer's legal department, four in-house lawyers each own different firm relationships, and each prepares for partner meetings in a personal way. One uses a tight overage threshold, another a loose one, and their notes look nothing alike.

Their legal ops lead already built a custom skill in Claude Cowork called `/counsel-spend-review`, made from an outside counsel review that was working well. The skill carries the team's billing guidelines, its variance thresholds and its talking-point format. Sharing it with teammates means legal ops and the in-house owners run every firm the same way, and every partner conversation starts from the same prep, whichever lawyer happens to own the relationship.